Finance at a brewery-tour booking company asked for the AI line item to disappear by month end. The developer's shortcut is to cancel the subscription and delete the project, assuming that this also cuts the link to the company's storage bucket.

The link would survive. On Claude Models on Google Cloud (Anthropic managed), neither canceling the subscription nor deleting the project takes a workspace off its bucket. That bucket is customer-owned storage, the part of Enterprise Frontier Safeguards (EFS, in beta) that keeps a workspace's Sealed Safety Data in your own cloud account.

Retire the bucket first, in this order, or you can lose data:

1. Respond to open Safety Cases and wait until they close.
2. Take every workspace off the bucket.
3. Confirm that no new objects arrive.
4. After the Anthropic account team confirms that Anthropic has stopped using the bucket, remove Anthropic's grants.

Cancel or delete afterward.